Agreeing to public release permits Anthropic to publish a research interview but does not oblige it to. An interview might be held back, for instance, because it falls short of Anthropic's criteria. When one is published, the purpose is open research and public understanding, and the participant should weigh the risks that come with publication. This choice may be presented in Anthropic Interviewer, the survey tool on Anthropic's consumer Claude products, under the terms for sessions finished on September 29, 2026 or later.